A test harness at a spreadsheet company replays the same agent scenarios against many Claude models on the Claude API. One scenario has the agent answer a user while a large workbook recalculates for minutes. The engineer wants the harness to skip that scenario on models that can't handle it, and to know this before sending anything.

The scenario depends on async tools, the Messages API feature in which an app declares the wait tool in `tools` and answers a slow call with a `tool_result` block whose `status` is `"running"`. It's available on select models only. On the Claude API, the Models API reports support per model in this field:

```
capabilities.async_tools.supported
```

The harness reads that value for each model before it sends a request, and uses it to run or skip the scenario. The check is described for the Claude API; other platforms have their own model lists.